**Q: Can I estimate my bill by multiplying every token in `usage.iterations` by its model's price? This is for Claude API requests with server-side fallback.**

That can overcount. Server-side fallback (beta, header `server-side-fallback-2026-07-01`) retries a refused request on another model, and a declined attempt lists its tokens in `usage.iterations` whether or not you were charged for it. Token counts alone don't tell you it was billed. For an attempt that declined before any output, billing depends on the refusal's category, which you read from `trigger.category` on the `fallback` block that comes after that attempt. Count the attempt only if that category is a billed one. An attempt that declined partway through its output is billed.